During a design review, a platform engineer asks how a language model could run a code security scanner in the middle of its own work, and what kind of scanner suits that job.

Anthropic's case study on Semgrep, a cybersecurity company, gives one answer. Semgrep's core SAST engine, its code analysis engine, is fast, transparent and source-based. Because of those three properties, the case study says, a Model Context Protocol (MCP) server makes it possible for large language models (LLMs) to dynamically call Semgrep as a tool.

In practice the engine does the scanning and the MCP server lets the model invoke it. Semgrep developed this as an open-source MCP tool, which enables AI assistants like Claude to scan their generated code for vulnerabilities before they deliver it.